**Comparison: Four Slide Defaults the pptx Skill Rejects, and Their Replacements**

Anthropic's pptx skill, published in the anthropics/skills GitHub repository, steers Claude away from several habitual design choices.

| Rejected choice | What the skill asks for |
|---|---|
| Generic blue, or colors with equal weight | A bold, content-informed palette led by one color |
| A color bar or accent stripe as motif | One distinctive element repeated on every slide |
| Text-only slides | An image, chart, icon or shape on each slide |
| Aptos as the default font | Safe-list fonts such as Arial or Calibri for body text |

**Color.** The palette should feel designed for the topic at hand, and one that would still "work" in a completely different presentation is not specific enough. The dominant color takes 60-70% of the visual weight, joined by 1-2 supporting tones and a single sharp accent.

**Motif.** Rounded image frames and icons in colored circles are the skill's examples of a repeating element. Claude picks one and carries it through the whole deck.

**Visuals.** Slides with text alone are forgettable, in the skill's view. It proposes four layouts: text on the left with an illustration on the right, rows pairing an icon with text, a 2x2 or 2x3 grid, and a half-bleed image, filling the left or right side, with content overlay.

**Font.** Aptos is Office's post-2023 default, and it fails in two places. The environment where the skill previews slides has no metric-compatible substitute for it, and older Office installs lack it. The skill therefore tells Claude never to default to it.